**Three outcomes of a structured output run in TypeScript (Claude Agent SDK)**

Validated data, exhausted attempts, and any other failure are the three outcomes a TypeScript program should separate on the result message. The first requires `msg.subtype === "success" && !msg.is_error && msg.structured_output`. The second is identified by the subtype `error_max_structured_output_retries`. The remainder ended with an error or without structured output. All three branches sit in a `for await` loop over `query()`, wrapped in `try/catch`, with the JSON Schema passed through `outputFormat`.

```typescript
import { query } from "@anthropic-ai/claude-agent-sdk";

const countSchema = {
  type: "object",
  properties: { total_count: { type: "number" } },
  required: ["total_count"]
};

try {
  for await (const msg of query({
    prompt: "Count the TODO comments in this codebase",
    options: { outputFormat: { type: "json_schema", schema: countSchema } }
  })) {
    if (msg.type !== "result") continue;
    if (msg.subtype === "success" && !msg.is_error && msg.structured_output) {
      console.log(msg.structured_output);
    } else if (msg.subtype === "error_max_structured_output_retries") {
      console.error("No valid output after multiple attempts");
    } else {
      console.error("Error result or no structured output");
    }
  }
} catch (error) {
  console.error(`Session failed: ${error}`);
}
```